**Q: Event stream vs. observability in Claude Managed Agents: same thing under two names?**

No, they are separate topics with separate concerns.

The event stream carries multiple event types, and consuming it involves three things. One is stream-first ordering. Another is reconnect and dedupe handling, where dedupe means discarding duplicate events around a reconnection. The third is steering patterns, for directing the agent's work.

Observability is the telemetry that Claude Managed Agents exposes: logging, tracing and usage telemetry.

For a client that follows a session live, study the event stream, including what happens on reconnect. For questions about logs, traces or how much was used, look at observability.